**Curious how the eligibility rules break down: is some part of Claude Managed Agents HIPAA eligible even if other parts aren't? I saw an exception for self-hosting somewhere.**

No part of it is. Claude Managed Agents (beta) is not eligible for HIPAA, and that status applies to all of its sub-features. Vaults, which hold an end user's credentials for third-party services and are referenced by ID at session creation, are one such sub-feature, so they are not HIPAA eligible either.

The exception you remember concerns a different program. For zero data retention (ZDR), Managed Agents is not eligible except for self-hosted Managed Agents under Legacy ZDR. That carve-out is stated for ZDR only; the HIPAA status comes without one.